`/commit-push-pr`, part of Anthropic's Commit Commands Plugin for Claude Code, builds its pull request (PR) description by analyzing all commits in the branch, not just the latest one. The description it writes has three parts: a summary of changes in 1-3 bullet points, a test plan checklist and Claude Code attribution.